**Communicating value as the harder job: a founder's view**

Getting people to understand why a product matters, and why they should care about it, is the real challenge for a founder, according to one builder profiled in Anthropic's "Day zero: founder stories" series. By comparison he considered the building easy, saying: "Today, it's surprisingly easy to build something high-quality, especially with tools like Claude." He wished he had seen this earlier. The opinion belongs to Kostiantyn Vlasenko, who made the iOS stress management app Respiro and gave it as an answer in the series' Claude Code Day Zero Questionnaire, dated May 1, 2026.